A developer comparing options for a wedding-seating planner has merged two entries in her notes into a single line, "Claude via AWS." Her co-founder asks whether Anthropic or Amazon would be running the service, and she finds that her notes say both.

Both answers appear because the line covers two separate products. Claude Platform on AWS is the Anthropic-operated alternative on AWS, and it is billed through AWS Marketplace. Claude in Amazon Bedrock runs on AWS-managed infrastructure, where Anthropic personnel have no access to the inference infrastructure. It serves the Messages API at `/anthropic/v1/messages` on the `bedrock-mantle` endpoint with AWS-native authentication and billing.

If the founders want Anthropic operating the service while they pay through AWS Marketplace, Claude Platform on AWS is the match. If they want AWS managing the infrastructure, Claude in Amazon Bedrock is the match.